Can a password or key be written next to the other options when you configure your own Claude Managed Agents server? It can't. A self-hosted server expects secrets to arrive as environment variables or by way of the cloud identity attached to its host, and everything else that you configure in a file lives in a single YAML settings file. Teams that don't have the self-hosted product yet should begin by contacting their Anthropic account team, which handles access requests.